**We verified our MCP tool names when we launched. The infra team is now reorganizing what sits behind the gateway. Anything to redo on the agent side?**

Yes: check the names again. In Claude Managed Agents on Amazon Bedrock (beta), do this whenever an AgentCore Gateway's targets or tools change. A target is what's behind the gateway, such as a Lambda function or your own MCP server, and its name is part of each tool's name, `<target>___<tool>`.

Compare every entry in the MCP toolset's `configs` (per-tool settings) with the gateway's current tool list. An entry that no longer matches raises no error, and the tool falls back to the toolset's `default_config`. That policy also covers tools the gateway adds later, which under `auto` can run without approval.